**Q: What's with the `<static_context>` tags in the Claude insurance chatbot example? What goes inside them?**

They wrap reference material in the Python prompt constants. The first such block, `STATIC_GREETINGS_AND_GENERAL`, contains the company description, the product list, business hours and the customer service number. Shortened, it looks like this:

```python
STATIC_GREETINGS_AND_GENERAL = """
<static_context>
Acme Auto Insurance: Your Trusted Companion on the Road
...
Acme Insurance offers the following products:
- Car insurance
- Electric car insurance
- Two-wheeler insurance

Business hours: Monday-Friday, 9 AM - 5 PM EST
Customer service number: 1-800-123-4567
</static_context>
"""
```

Product details follow the same pattern in blocks of their own: `STATIC_CAR_INSURANCE` for car coverage and `STATIC_ELECTRIC_CAR_INSURANCE` for electric car coverage, each opening and closing with the same tags.